**Hi all! I changed only the model ID, from `claude-opus-5-5` to `claude-fable-5-2`. No errors, but latency and results look different. Is some default behind this?**

Check whether your requests set `effort`, the parameter that controls how deeply the model thinks. Claude Opus 5.5 defaults to `medium`, and Claude Fable 5.2 defaults to `high`, so a request that leaves `effort` out runs one level higher after the switch. Nothing fails; the difference appears only in cost, latency and results.

Set `effort` explicitly on the migrated requests. Next, re-run your effort sweep, meaning a comparison of effort levels, on your own evals. Finally, take new cost and latency baselines for Claude Fable 5.2.